Skill recognition in Claude is triggered by the request itself. When a user mentions a task related to an existing skill's name or purpose, Claude can recognize the match and load that skill. Take a user who has created a QBR (quarterly business review) skill and then asks for a quarterly business review presentation. Claude loads the skill, its thinking shows "Reading QBR skill", and the deck follows the user's brand guidelines and preferred structure from the start. Skills require Code execution and file creation to be turned on.